**`/contact_center/dispositions/sets` in the Zoom Contact Center API**

Disposition sets have their own path beneath `/contact_center/dispositions`. GET on `/sets` lists them and POST creates one. A single set is identified by `{dispositionSetId}` and is retrieved with GET, updated with PATCH and deleted with DELETE. The reference in the partner-built Zoom plugin (anthropics/knowledge-work-plugins) includes these five operations in the Dispositions tag.

```
GET    /contact_center/dispositions/sets                      listSets
POST   /contact_center/dispositions/sets                      createSet
GET    /contact_center/dispositions/sets/{dispositionSetId}   getSet
PATCH  /contact_center/dispositions/sets/{dispositionSetId}   updateSet
DELETE /contact_center/dispositions/sets/{dispositionSetId}   deleteSet
```